Wi-Fi on a construction site is unreliable, and the tablet app following a materials-estimate agent keeps losing its feed. Each time the Ruby backend rejoins, lines are either repeated or absent.

Reconnecting to a Claude Managed Agents session takes three steps in order. Open the stream so live events buffer, collect past event IDs in a `Set`, then read live events and skip the known ones.

```ruby
require "set"

stream = client.beta.sessions.events.stream_events(session.id)

seen = Set.new
client.beta.sessions.events.list(session.id).auto_paging_each { |past| seen << past.id }

stream.each do |event|
  next if seen.include?(event.id)
  seen << event.id
  # handle the event
end
```

Skipping must not hide pending decisions. Paused calls still need a `user.tool_confirmation`, and that includes an `ask` in the history with no confirmation and no result. Deny it if nobody is watching. On an idle event with `:requires_action`, keep streaming.